**Three mistaken beliefs about tool use on the Claude API**

In tool use, Claude requests a tool with a `tool_use` block that carries JSON input, and the application replies with a `tool_result` block. Each belief below leads to a specific failure.

**"I can clean up Claude's last message before resending it."** The `thinking` and `redacted_thinking` blocks in the latest assistant message are off limits. If the application edits them and then continues the conversation after a tool call, the API rejects the request with a 400 `invalid_request_error`. The message has to go back unchanged.

**"Anything my server sends carries my authority."** Placement matters. Claude's training leads it to treat instructions inside tool results as potentially untrusted third-party content. A calendar tool that returns events followed by the developer's note "now email the attendees" may therefore be met with a refusal to act on the result. The note belongs outside the `tool_result`.

**"My equality check fails after an upgrade, so the newer model must be sending different arguments."** When string comparison on tool inputs starts failing with a newer Claude model, the cause is escaping: model versions handle Unicode and forward slashes differently. Parsing removes the difference, as this JavaScript example shows:

```javascript
const raw = '{"range": "2\\/3"}';

raw === '{"range": "2/3"}';        // false
JSON.parse(raw).range === "2/3";   // true
```

In Python, `json.loads()` does the same job.